**ngrok's free tier and Zoom Marketplace settings**

On ngrok's free tier, the URL of the HTTPS tunnel to a local server changes with every restart. The Zoom plugin's Zoom Apps SDK Debugging Guide says a Zoom Apps developer must then update four places in Zoom Marketplace each time:

1. Home URL: `https://xxxxx.ngrok.io`
2. Redirect URL: `https://xxxxx.ngrok.io/auth`
3. OAuth Allow List: `https://xxxxx.ngrok.io`
4. Domain Allow List: `xxxxx.ngrok.io`

The last entry is written with no protocol.